A federated credential ties a user-assigned managed identity to one Kubernetes service account when Azure Kubernetes Service (AKS) pods use Entra Workload Identity to reach the Claude API. `--identity-name` selects the identity, `--issuer` takes the cluster's OIDC issuer URL (printed by `az aks show` with `--query oidcIssuerProfile.issuerUrl -o tsv`, stored here in `AKS_OIDC_ISSUER`), `--subject` names the service account, and `--audience` is Entra's fixed value.

```bash
az identity federated-credential create \
  --resource-group <RESOURCE_GROUP> \
  --identity-name claude-inference-identity \
  --name claude-inference-aks \
  --issuer "$AKS_OIDC_ISSUER" \
  --subject system:serviceaccount:inference:claude-inference \
  --audience api://AzureADTokenExchange
```